Keeping cache hits frequent and retaining all earlier thinking on Claude Fable 5.2 both come from the same harness habit. Because Claude Fable 5.2 uses preserved thinking, editing a past message, the system prompt, or the tools invalidates later thinking blocks. A harness that only adds new turns avoids that loss. If the conversation must shrink, it should do so through context editing or compaction and by no other edit. This habit is called keeping the history append-only.